**Q: Which Claude Code setting makes people sign in with Anthropic, and who can set it?**

That is `enforceAnthropicSignIn`. It requires either a claude.ai login on Anthropic's API or an Enterprise Admin Console sign-in. The key has `Managed` scope, so it can only go in the managed settings an organization deploys, and not in `~/.claude/settings.json`, `.claude/settings.json` or `.claude/settings.local.json`.

A related key, `forceLoginMethod`, does a different job: it restricts login to claude.ai, Claude Console, or a cloud gateway, and it can go in any settings file.